**Self-hosted Agent Proxy and restricted compliance settings**

The self-hosted Agent Proxy, a public beta proxy for Claude Code sessions in self-hosted environments, isn't available to organizations with any of these: HIPAA enabled, customer-managed encryption keys (CMEK), or FERPA settings. Claude for Teachers organizations have FERPA settings. Zero Data Retention, BAA, and CMEK agreements don't cover the proxy. The availability limits of self-hosted environments apply to it as well, including for Zero Data Retention.